**Q: Once break-trace has both records, what does it actually compare? I've done recs for years and want to know if it checks the things I would.**

The diff step of the break-trace skill, in the GL Reconciler plugin of Anthropic's anthropics/financial-services repository, lines up the general ledger (GL) posting and the subledger transaction on these attributes:

- posting date
- FX (foreign exchange) rate and date
- account mapping
- quantity sign
- amount sign

The skill gives its reasoning in one line: "The differing attribute is usually the cause." The word "usually" matters, since the comparison points to the likely origin of the reconciliation break without guaranteeing it. This diff is the third step, following the GL pull through the internal-gl MCP and the subledger pull through the subledger MCP.